Two conditions call for reclassifying a matter's materiality after settlement activity: the offer, counter or acceptance moves exposure, or it shifts the matter from contested to probable-and-estimable. The stated reason for asking at all is that settlement activity often triggers such a reclassification. Both the conditions and the reason appear in the prompt that Claude is told to give for strategy events (posture shifts and settlement offers made or received) under the `/matter-update` skill, part of the litigation-legal plugin in Anthropic's anthropics/claude-for-legal GitHub repository.